**Tracing exercise: two scripts, one message and a stop**

This exercise follows a Claude Managed Agents session with async tools (beta, select models). In such a session the agent cannot call tools directly. It writes short scripts, Anthropic's servers run them, and the scripts call the agent's built-in, MCP and custom tools, any of which can run while the agent continues.

**Moment 1.** The agent starts script A, which calls a custom tool that encodes a video, and script B, which calls an MCP tool that fetches captions. Then it waits. *What can wake it?* Output from a script, the end of a script, or an incoming message.

**Moment 2.** The user writes, "Suggest a title." *What are the agent's options?* It can respond, start more scripts or wait again. Here it responds and goes back to waiting.

**Moment 3.** The caption call gets its result, and script B's code completes. *Is B open?* No. A call is open only until it has a result, and a script whose code has completed with no open calls is no longer open.

**Moment 4.** Script A's code completes, but the encoding call has no result. *Is A open?* Yes. It stays open until that call has a result or the server ends the script.

**Moment 5.** The session's budget halts the agent. *What is this called, and what happens to A?* It is a stop, which a refusal or many errors can also cause. A stop usually leaves the agent's scripts open, so expect A to remain open.